**`linked_organization_billing_unavailable` inside a stream**

In Claude Platform linked billing (beta), `linked_organization_billing_unavailable` can cut a streamed Claude API reply after HTTP status `200` has gone out. Its form depends on the endpoint:

| Endpoint | How it arrives |
| --- | --- |
| `/v1/messages` | An `error` event; `error.type` is `billing_error` and `error.details.error_code` holds this code |
| `/v1/chat/completions` | A last `data:` line with an OpenAI error object; `error.code` is `billing_error`, and no `[DONE]` follows |

On `/v1/messages`, the Anthropic SDK's error class for a `402` doesn't catch the event.